Whether a developer must ask Claude to reason depends on which Claude Platform API carries the request. Nothing needs to be switched on in Managed Agents, where reasoning sized to each request is permanently active. Messages API requests normally get it without asking too, although some models answer without thinking unless the request opts in. The opt-in for those models is the following request field, which selects adaptive thinking:

```json
{
  "thinking": {"type": "adaptive"}
}
```